# Decision Guide: When the Concept-Map Template Fits

Anthropic's Playground plugin, in the GitHub repository anthropics/claude-plugins-official, builds playgrounds: self-contained HTML files where a user explores something visually and copies out a prompt. The questions below indicate when the playground skill's concept-map template applies.

**Is the goal learning, exploration or mapping relationships?** The template is meant for those goals, and lists concept maps, knowledge gap identification, scope mapping, and task decomposition with dependencies as its cases.

**Does the topic resemble one of the template's examples?** It gives five:

- A codebase architecture map, covering modules, data flow and state management.
- Framework learning, such as how React hooks connect or the Next.js data fetching layers.
- System design, showing services, databases, queues and caches and how they relate.
- Task decomposition, running from goals to sub-tasks with dependency arrows and knowledge tags.
- An API surface map, with endpoints grouped by resource, shared middleware and auth layers.

**Will the user work on the picture itself?** The template distinguishes canvas-based playgrounds from the two-panel split on this point. On a canvas, the interactive visual is the control. Instead of adjusting sliders, people drag nodes and draw connections, while a sidebar adds toggles and list controls as a supplement.

**Is the subject a codebase or domain?** In that case the template has Claude add two kinds of preset. "Zoom out" hides internal nodes so that only top-level ones show. "Focus on [layer]" highlights the nodes belonging to one area.